Planning a task and reading back a simple tool result ask for very different amounts of thought, and an agent on the Claude API moves between such steps constantly. Claude judges each request afresh, so it might reason before calling its first tool, after one of the results comes back, or at no point in the loop. Write the agent so that thinking blocks may be present or absent in any response. This fresh per-request decision is adaptive thinking.